**Q: We're writing our own eval harness for the single-agent-loop-kit. What does it have to call, and what does it log?**

Under the Baseline step of Anthropic's kit, the runner must call the app's real entry point, so that routing, retries and context assembly are all exercised. For each task it records the pass or score, wall-clock latency, input and output tokens, the number of model calls, and which agents ran. That last item is the `by_agent` field, and it can't be left out, because the kit's later chain check, which looks at subagents that run in chains, needs it.